**`claude_code_security_scan_project_visibility_updated`**

This activity type, modeled as the `ClaudeCodeSecurityScanProjectVisibilityUpdated` object, appears in the Compliance API feed at `GET /v1/compliance/activities`. It records that a Claude Code Security scan project was shared with the organization or made private. `scan_project_id` identifies the project, and `action` is `"shared"`, `"unshared"` or `"unspecified"`. An optional `access_via` field says how the actor was authorized to make the change.